`BetaBrowserState` is what a Python driver for Claude's browser use tool (beta toolset) returns from `_browser_state`, the state report every driver must define. It carries `tabs`, a list of `BetaBrowserStateTabEntryParam` entries, and `state_changes`. The constructor forwards toolset options with `super().__init__(**options)`. Here `backend` is your own browser automation wrapper.

```python
def _browser_state(self, context: BetaToolsetCallContext) -> BetaBrowserState:
    return BetaBrowserState(
        tabs=[
            BetaBrowserStateTabEntryParam(
                tab_id=tab.id,
                title=tab.title,
                url=tab.url,
                active=tab.id == self.backend.active,
            )
            for tab in self.backend.tabs()
        ],
        state_changes=self.backend.drain_changes(),
    )
```